**Can I see added versus deleted lines, per model, in Claude Code metrics?**

*We'd love a chart of how much code Claude Code writes compared with how much it deletes, ideally split by model. Possible with the OpenTelemetry export?*

Yes, use `claude_code.lines_of_code.count`. Claude Code increments this metric whenever code is added or removed, so the raw total mixes both directions. Two attributes let you separate things. `type` is either `"added"` or `"removed"`, which gives you the written-versus-deleted split. `model` holds the identifier of the model that made the change, for example "claude-sonnet-5". Group by both for one series per model and direction. The metric is a plain count with no unit, and it also has the standard attributes that every Claude Code metric includes.